# True or false: five claims about Entra federation with the Claude API

Workload Identity Federation lets an Azure workload exchange a Microsoft Entra ID token for an Anthropic access token. A federation rule at Anthropic matches the token's claims. The claim details below apply to v2.0 tokens, since names and values differ in v1.0.

**"Every Azure app that calls Claude needs its own audience registration."** False. One app registration stands for the Claude API audience, and all workloads in the tenant request tokens for it. `az ad app create --display-name claude-api-federation --query appId -o tsv` creates it and returns the `APP_ID`. The audience resolves only after `az ad sp create --id "$APP_ID"` adds a service principal.

**"The audience's identifier URI should be `https://api.anthropic.com`."** False. Entra limits `https://` URIs to domains verified for your own tenant, so most tenants cannot register that one. Use `api://<APP_ID>`, which Entra accepts everywhere.

**"The rule's `audience` field holds a GUID."** True. It must equal the token's `aud` exactly, and `aud` is the registration's client ID, `<APP_ID>`. Matching `tid`, the tenant ID, only adds defense in depth, because the issuer URL already pins the tenant.

**"For a managed identity, matching `azp` is broader than matching `oid`."** False. The `azp` claim, the caller's client ID, authorizes every workload sharing one app registration, but a managed identity's `azp` is unique to it. The two are equivalent there, and `oid` is the default.

**"Azure Functions can get its token from `169.254.169.254`."** False. Azure Instance Metadata Service (IMDS) at `http://169.254.169.254/metadata/identity/oauth2/token` serves VMs and VM Scale Sets, with `Metadata: true` and `api-version=2018-02-01`. Functions, App Service and Container Apps call the URL in `IDENTITY_ENDPOINT` with `api-version=2019-08-01` and `X-IDENTITY-HEADER` set to the value of `IDENTITY_HEADER`.